**Everything worked until I ran `claude-science update` on our Linux box. Now it stops with a Sandbox unavailable error. Can I roll back and forget about it?**

You can roll back, though it may not last. If the Claude Science desktop app on Linux stops after `claude-science update` with a `Sandbox unavailable:` message that bubblewrap wasn't found in a system folder (`bwrap not found in` or `bwrap was found on PATH at`), or with `Sandbox unavailable: socat is required for Linux sandbox networking`, you can go back to version 0.1.70. The catch is that if Anthropic requires a later version, Claude doesn't reply on 0.1.70 until you update. Installing bubblewrap and socat in a system folder addresses the cause. The standalone app has also closed, and Claude Science is now in Claude.